Exposing a database, an API or a file system as structured tools inside Claude Code is the job that plugin authors can hand to the Model Context Protocol (MCP). One service can supply 10+ related tools, OAuth and complex authentication flows can be handled, and the servers can ship with the plugin so that setup is automatic. This list of key capabilities comes from mcp-integration, the skill in the plugin-dev toolkit that covers MCP servers in Claude Code plugins.